A newly hired sales development rep, Tomás, hears colleagues at his old company describe a ready-made set of sales commands in Claude Cowork. At his new employer an admin manages plugins, and he cannot find that set. He has a prospect call on Thursday and wonders whether he must wait.

What he heard about is the Sales plugin for Claude Cowork. It helps users prospect, craft outreach, build deal strategy, prep for calls, manage their pipeline and write personalized messaging, and it ships with skills such as /account-research. For an account brief, the plugin is optional. When an admin manages plugins and the Sales plugin isn't available yet, Tomás can skip that step and type a plain prompt in Cowork that names the account, the sources to pull from, the sections to cover and the folder to save to.